`deniedModels` turns off chosen Claude models in Claude Desktop on third-party (3P), version 20.10192.0 or later, by removing them from the picker and starting no chat, task, or Code session on them. Its coverage has three gaps. The key doesn't cover the Claude add-in for Microsoft 365. It doesn't cover Claude Code in a terminal. It also doesn't cover subagents on an SSH host where a launcher starts Claude Code.